**I'm new to agent view in Claude Code. Do I need to memorize the values for model and effort, and how do I take a choice back?**

No memorizing is needed. In the dispatch input, the box in `claude agents` where you type new tasks, `/model`, `/effort`, and `/fast` work in two ways. Put a value after the command, as in `/model opus`, or type the command alone and choose from a list.

To undo a choice, give `default` as the value:

```text
/effort default
```

The settings apply to sessions dispatched afterward from that agent view window. `/effort`, `/fast`, and a bare `/model` need Claude Code v2.1.299 or later, and agent view itself is in research preview.